A freelance consultant named Adaeze is setting up an AI assistant for a client's marketing agency. The agency's workspace already has an authorized connection, and she wants the steps written down before she changes anything: what to configure, how access gets granted, and how to try it out.

The mcp-agent-connection-plan skill handles this. It is one of 12 skills in MCP Connections - Automations.app, a Claude marketplace plugin made by Automations.app. The skill prepares an MCP connection plan for an AI host, the application on the AI side of the connection, and it works from an authorized workspace connection.

The plan includes three parts. One is the supported host configuration. Another is the grant flow, the sequence by which access is given. The third is a read-only test, which lets Adaeze check the connection by reading rather than changing data.